# A Conversation About Caching and Priority Tier on Claude Sonnet 4.6

*Two engineers are looking at a dashboard. Their organization has an existing Priority Tier commitment for `claude-sonnet-4-6` on the Claude API. This legacy tier, which is no longer sold, prioritizes its requests over all others.*

**Ines:** Our committed input capacity drains faster than the raw token counts suggest.

**Tomas:** Capacity is weighted by token type, reflecting relative pricing. An ordinary input token counts as 1. A token written to the cache counts as 1.25 with a 5-minute TTL, which is the entry's time to live, and as 2.00 with a 1-hour TTL.

**Ines:** We write an 8,000-token prompt with the 1-hour TTL, so that uses 16,000.

**Tomas:** With five minutes it would be 10,000. Reads are much lighter on capacity at 0.1 per token, so each read of that prompt counts as 800.

**Ines:** Where can I watch this?

**Tomas:** Send Messages API requests with `service_tier="auto"`. Since the model has a commitment, responses include `anthropic-priority-input-tokens-limit`, `anthropic-priority-input-tokens-remaining` and `anthropic-priority-input-tokens-reset`. Output has `anthropic-priority-output-tokens-limit`, `anthropic-priority-output-tokens-remaining` and `anthropic-priority-output-tokens-reset`. The reset values are timestamps like `2025-01-12T23:12:21Z`.

**Ines:** Suppose input capacity runs short but output is fine.

**Tomas:** Anthropic assigns Priority Tier when we have enough input tokens per minute and enough output tokens per minute. Without that, the request proceeds at standard tier.

**Ines:** So nothing gets rejected?

**Tomas:** Rejection can still come from the regular rate limits. Priority Tier requests draw on those too, and a request that would exceed them is declined.